An internal wiki page at a recipe-subscription company lists which Claude products run without Anthropic storing prompts. A developer compiled it long ago, teammates have edited it from memory, and two rows now contradict each other just as a new meal-planner feature is being scoped.

The list concerns eligibility for zero data retention (ZDR), an arrangement under which Anthropic does not store prompts or responses at rest after the API response is returned, except where needed to comply with law or combat misuse. The most up-to-date information on which Claude products and features are ZDR-eligible comes from two places: the company's contract terms and its Anthropic account representative. Anthropic's feature eligibility table, which lists the API features each arrangement covers, is useful for planning. To settle the conflicting rows, the developer should read the contract or ask the representative, then correct the wiki.